Standard input is where a spawned dispatch script finds the credential for a self-hosted Claude Managed Agents session. Under `ant beta:worker poll --on-work`, the work item arrives there as JSON, while the variable `ANTHROPIC_WORK_SECRET` is left for the script to fill. The script pulls out the `secret` field, hands it only to the sandbox running that session and keeps it out of logs. The filter that reads the field is `jq -r '.secret // empty'`.